**The `page` parameter of List Credentials**

`page` is an optional string query parameter of List Credentials, the beta Claude API endpoint `GET /v1/vaults/{vault_id}/credentials` for listing a vault's credentials. It takes the `next_page` value from a previous List Credentials response and fetches the page that follows. A request without `page` returns the first page. In this example, the shell variable `NEXT_PAGE` holds the earlier response's `next_page` token.

```bash
curl -G https://api.anthropic.com/v1/vaults/$VAULT_ID/credentials \
    --data-urlencode "page=$NEXT_PAGE" \
    -H 'anthropic-version: 2026-10-21' \
    -H 'anthropic-beta: managed-agents-2026-04-01' \
    -H "Authorization: Bearer $ANTHROPIC_API_KEY"
```